**Q: The review agent can read files, and my key file sits right next to the script. What stops it from quoting the key in a finding?**

A permission rule that the script applies to itself. By default `scheduled_review.py`, the Claude Cookbook's scheduled repository reviewer built on the Python Claude Agent SDK, denies itself `Read` access to its service directory, the folder it runs from (for example `/srv/reviewer`). The environment file `reviewer.env`, which holds `ANTHROPIC_API_KEY`, lives there, so it stays out of any finding.

That rule has a consequence for layout. If the repository under review were inside the service directory, the same denial would blind the review. The script therefore refuses that arrangement outright, stopping at startup with a `reason=repository-inside-service-directory` usage line. Keep the repository somewhere outside the service directory.